The `read_only_roots` list of `AgentToolContext`, written `readOnlyRoots` or `ReadOnlyRoots` depending on the SDK language, makes two file tools, `write` and `edit`, refuse any path under the listed directories in a self-hosted Claude Managed Agents sandbox. It has no effect on `bash`, which the file-tool confinement does not constrain. Memory store directories need no manual entry, because `EnvironmentWorker` adds those of the current session to the `allowed_roots` / `read_only_roots` lists itself.